**Learning Claude API tool use one concept at a time**

Developers who want to write an agentic loop themselves before relying on the SDK's tool runner can follow Anthropic's five-step path for the Claude API. Each step, called a ring, adds one new idea to a calendar-management agent and runs without code from earlier steps. The first ring makes one tool call, a later one builds the loop manually, and the tool runner abstraction finally replaces it. This walkthrough is titled "Build a tool-using agent."